The sandboxed Bash tool is an isolation feature built into Claude Code. It relies on operating system primitives to limit which files and which network destinations a command can reach, and it applies to the commands Claude runs through the Bash, PowerShell, and Monitor tools. Native Windows is not supported. Someone working on a Windows host has two ways around that limit: run Claude Code in WSL2, where the Bash sandbox works, or use a container or a virtual machine for isolation instead.